Hana freelances, and a client wants a Zoom prototype by Friday and a sturdier version a month later. She would rather adapt working code than start from nothing.

The `examples/` folder of the `zoom-oauth` skill, part of the partner-built Zoom plugin in Anthropic's knowledge-work-plugins repository, holds complete working code in seven files. Two are minimal: `s2s-oauth-basic.md` for Server-to-Server (S2S) OAuth and `user-oauth-basic.md` for User OAuth. Two are production patterns: `s2s-oauth-redis.md` adds Redis caching, and `user-oauth-mysql.md` adds MySQL plus encryption. The other three handle specific needs: `device-flow.md` for device authorization, `pkce-implementation.md` for PKCE (Proof Key for Code Exchange) in single-page and mobile apps, and `token-refresh.md` for an auto-refresh middleware pattern.

Hana can start Friday's prototype from the basic file for her flow, then move to the matching production file.